**At what point does an agent get its skills in Claude Managed Agents: when I define the agent, or when I send it work?**

Attached skills go on the agent when you create it. The creation call takes a `skills` array (`Skills` in the C# and Go SDKs), and every entry in it describes one skill through three fields: `type`, `skill_id`, and an optional `version`. In Python:

```python
import anthropic

client = anthropic.Anthropic()

agent = client.beta.agents.create(
    name="Report Writer",
    model="claude-opus-5-6",
    system="You write quarterly reports.",
    skills=[
        {"type": "anthropic", "skill_id": "docx", "version": "latest"},
    ],
)
```

Here `type` marks the skill as pre-built by Anthropic, `skill_id` identifies the Word skill, and `version` could have been left out. The feature is in beta, and agents on Amazon Bedrock get skills from folders instead.